`AGENTS.md`, `CLAUDE.md` and stored memory need careful placement when other people can edit them and the user would not expect Claude to trust them. Such text goes only in a `tool_result` block, and that includes its very first version. Three locations are ruled out: a system message, which Claude follows as the developer's own instruction; the text of a user message; and, in new conversations, the top-level `system` field.